**Q: I was going to name my Claude skill something like brand-guidelines, all lowercase with a hyphen. Is that the convention?**

Yes, and brand-guidelines is one of the two sample names in Anthropic's guide to creating Skills, alongside pdf-editor. A skill is a set of custom instructions for Claude, written in a SKILL.md file, and its name acts as a clear identifier. The guide says the name should be straightforward and descriptive, written in lowercase with hyphens, and kept short and clear. The choice matters beyond tidiness: the name and the description are the only parts of SKILL.md that influence triggering, meaning whether Claude calls the skill.